"I want all the agents in my migration workflow on the same model, but my code reviewer has to stay on the one I picked for it." That was the request from Mei, a data engineer who uses Claude Code workflows for bulk schema changes and separate subagents for review.

Claude Code 2.1.296 (October 9, 2026) added an environment variable that draws this line: `CLAUDE_CODE_WORKFLOW_SUBAGENT_MODEL`. It runs every workflow agent on one model while other subagents keep their own models.

Mei sets the variable to the model she wants for workflow work. All agents of her migration workflow then run on that model, and her review subagent, which is not a workflow agent, keeps its model. The variable arrived in 2.1.296, so she checks her installation with `claude --version` before relying on it.